Now and then, Marek's MCP client asks about a job it has just started and is told that no such job exists. He patched this with a short sleep before the first status check, which works most of the time.

What he has is a race condition, and SEP-1686 (Tasks, created 2025-10-20) has a signal designed for it. The proposal is a historical record of the experimental tasks feature in the `2025-11-25` Model Context Protocol specification. When a receiver (the party handling the request) creates a task, it sends a `notifications/tasks/created` notification to announce that the task is ready for polling. Marek can remove the sleep and begin calling `tasks/get`, the method that returns a task's current state, once that notification arrives. His client then avoids polling for a task that does not yet exist on the receiver. The draft specification shifts tasks to the `io.modelcontextprotocol/tasks` extension (SEP-2663).